**My plan was to put our conversation identifier into the `messages` array so tracing could pick it up. Is that how you label a Claude Messages API call for OpenTelemetry in Ruby?**

Leave `messages` as it is. The Anthropic Ruby SDK takes an OpenTelemetry conversation ID through `request_options:`, an argument of `client.messages.create` that sits next to `model`, `max_tokens` and `messages`:

```ruby
message = client.messages.create(
  model: "claude-opus-5-6",
  max_tokens: 1024,
  messages: [{role: "user", content: "Hello, Claude"}],
  request_options: {open_telemetry: {conversation_id: "conv_42"}}
)
```

The nesting has two levels: `request_options` contains `open_telemetry`, and `open_telemetry` contains `conversation_id`. Replace the example string `"conv_42"` with your own identifier. Since it is passed as a request option, the ID is attached to this one Messages API call.